**Protected health information and per-customer IDs on Claude**

Protected health information (PHI) does not belong in the records that a Claude-based platform creates for its end customers through the user profiles API. The reason is that this API is not a HIPAA-eligible service. More broadly, a platform has no need to tell Anthropic who its customers are: the identifier Anthropic issues is opaque and carries no details about the customer, so a user profile works without identifying information.